Linked organizations are the workload organizations that sit beneath the parent organization in a Claude Enterprise tenant. A tenant has one parent, which centralizes identity, SSO and SCIM for all of them. Compliance API enablement follows the same structure: it takes place at the parent organization level and cascades down to every linked organization, whether that organization is on claude.ai or Claude Console.